### Verbose mode's token counter

Verbose mode in Claude Code adds a token counter to the notification area, which outside fullscreen rendering sits on the right side of the status line row. The status line is the custom bar filled by the shell script set in `statusLine`. The counter shows the size of the context as the last API response reported it. It is a different figure from the per-turn count that Claude Code displays beside the spinner.